**Running a slow hook without holding up Claude**

*My test suite takes ages and my Claude Code hook blocks everything while it runs. Can it go in the background and still tell Claude when something breaks?*

Command hooks have two fields for this. With `async: true`, the hook runs in the background without blocking. With `asyncRewake: true`, it also runs in the background, and it wakes Claude if it exits with code 2. Claude then sees the hook's stderr as a system reminder, or its stdout when stderr is empty, and can react to the long-running failure.

You want the second one, with a script that exits 2 when tests fail:

```json
{
  "type": "command",
  "command": "/path/to/run-tests.sh",
  "asyncRewake": true
}
```

Claude Code ignores both fields on the `Interrupt` event.